A battery-chemistry startup's developer keeps a spreadsheet with one column to fill: "our key, yes or no." The rows are files dropped into chats and projects, the desktop agent, the email helper, the research tool, backup copies, and sign-offs on security reviews.

The startup uses Claude Enterprise with customer-managed encryption keys (CMEK), where its own key encrypts Claude data. Most rows get a yes:

- Chat attachments and project attachments.
- Cowork in Claude Desktop.
- Office agents, including Claude for Outlook.
- Claude Science, which is in beta.
- Backups and snapshots, which inherit the key.

The last row needs two cells. On Security posture attestations, the comments are encrypted with the startup's key, but the rest of each attestation is not. The developer splits the row into "comments: yes" and "remainder: no."